**Comparison: which `IZoomVideoSDKDelegate` callbacks begin with a helper**

The Zoom Video SDK for Windows groups features into helper objects, such as `IZoomVideoSDKVideoHelper` for video. Many methods of its callback interface, `IZoomVideoSDKDelegate`, receive the matching helper as their first argument. The table follows the Windows API reference of the partner-built Zoom plugin in Anthropic's knowledge-work-plugins repository. "User list" means `IVideoSDKVector<IZoomVideoSDKUser*>*`, and "user" means `IZoomVideoSDKUser*`.

| Helper | Callbacks | Remaining arguments |
|---|---|---|
| `IZoomVideoSDKUserHelper*` | `onUserJoin`, `onUserLeave` | user list |
| `IZoomVideoSDKUserHelper*` | `onUserHostChanged` | user |
| `IZoomVideoSDKVideoHelper*` | `onUserVideoStatusChanged`, `onSpotlightVideoChanged` | user list |
| `IZoomVideoSDKAudioHelper*` | `onUserAudioStatusChanged`, `onUserActiveAudioChanged` | user list |
| `IZoomVideoSDKShareHelper*` | `onUserShareStatusChanged`, `onShareContentChanged`, `onShareContentSizeChanged` | user, `IZoomVideoSDKShareAction*` |
| `IZoomVideoSDKShareHelper*` | `onFailedToStartShare` | user |
| `IZoomVideoSDKChatHelper*` | `onChatNewMessageNotify` | `IZoomVideoSDKChatMessage* messageItem` |
| `IZoomVideoSDKChatHelper*` | `onChatMsgDeleteNotification` | `const zchar_t* msgID`, `ZoomVideoSDKChatMessageDeleteType deleteBy` |
| `IZoomVideoSDKChatHelper*` | `onChatPrivilegeChanged` | `ZoomVideoSDKChatPrivilegeType privilege` |
| `IZoomVideoSDKLiveStreamHelper*` | `onLiveStreamStatusChanged` | `ZoomVideoSDKLiveStreamStatus status` |

Video and audio status callbacks report on a list of users, whereas share callbacks concern one user at a time.

Some neighbours of these callbacks break the pattern. `onUserManagerChanged` and `onUserNameChanged` carry a user and nothing else. The command channel pair, `onCommandReceived(IZoomVideoSDKUser* sender, const zchar_t* strCmd)` and `onCommandChannelConnectResult(bool isSuccess)`, has no helper. The five incoming live stream callbacks also lack one and open with `bool bSuccess`. Four of them (`onBindIncomingLiveStreamResponse`, `onUnbindIncomingLiveStreamResponse`, `onStartIncomingLiveStreamResponse`, `onStopIncomingLiveStreamResponse`) follow it with `const zchar_t* strStreamKeyID`, and `onIncomingLiveStreamStatusResponse` follows it with an `IVideoSDKVector<IncomingLiveStreamStatus>*`.